**Could we publish our Linked billing app first and sort out client authentication next sprint? We're invoiced by Anthropic, and it looks like most of the requirements are waived for us.**

No, the order has to be the reverse: set up client authentication, then publish. It's the prerequisite that survives for organizations on invoiced billing, meaning Anthropic invoices them for API usage and they don't buy prepaid credits.

You're right that several requirements fall away. Your organization proves no domain, the app can be published without a homepage, and the rule for redirect URIs doesn't apply. Client authentication isn't among those waivers, so move it into the sprint before launch. Linked billing is part of the Claude Platform OAuth beta, which might not be suitable for production use.